# Risk register: scripting team changes with the Claude Admin API

A platform team plans to script joiners and leavers in its Claude Console organization using the Admin API, which manages members, invites, workspaces, and API keys programmatically. Four risks were recorded before the build started.

| ID | Risk | Cause | Response |
| --- | --- | --- | --- |
| R1 | A new hire's invite is dead by their start date. | Organization invites expire 21 days after they are issued, and that period can't be configured. | Send each invite fewer than 21 days before the person is expected to accept. |
| R2 | The joiner script can't hand out an API key. | Keys are created in the Claude Console, so the Admin API can't automate provisioning. | Add a manual Console step to the joiner process. |
| R3 | A production integration breaks when an engineer leaves. | An integration that authenticates with a personal key stops working once that key's user is removed from the organization. | Move shared integrations to service account keys. |
| R4 | A departing admin keeps access. | Removing an admin through the API works only with the right credential, and in a few organizations it returns a 400 error with any credential. | Check the result of every removal and alert a person when one fails. |

**Note on R3.** A service account is a non-human identity (`svac_...`). An integration using one of its keys carries on after the key's creator is removed, provided the service account itself isn't archived. The team therefore tracks which integrations depend on each service account.

**Note on R4.** A failed request to remove access leaves the access in place. Switching credentials won't clear the 400 in the few organizations where every credential receives it, so the script reports the failure and doesn't mark the person as removed.